**Five mistaken beliefs about thinking errors on Claude Platform**

Newer Claude models run a history-editing check: a thinking block sent back after the conversation before it changed can draw a 400 reading "The block is bound to a different conversation." Four of the beliefs below concern that check, and one concerns older models.

*"The check applies only to accounts that opt in."* On Claude Fable 5.2, Claude Mythos 5.2, Claude Opus 5.6 and Claude Sonnet 5.6, all accounts are subject to it.

*"A long-standing cloud account is exempt."* The only date involved covers Amazon Bedrock and Vertex in cases where the 400 is merely possible because `prefix_mismatch_behavior` is unset, as with Claude Opus 5.5. There it applies to accounts and projects whose first use of Claude on that platform fell on or after August 31, 2026. For earlier ones it might or might not occur. Age rules nothing out, and the fix costs every account the same work.

*"Counting tokens cannot trigger it."* The `count_tokens` endpoint can answer with this very 400.

*"A batch with no failed items proves the history is intact."* In the Message Batches API, leaving `prefix_mismatch_behavior` unset means mismatched blocks are dropped, or on some models can be let through, and the item does not fail. To see such items marked `errored`, set the field to `"error"`, which requires the beta header `thinking-binding-controls-2026-08-01`.

*"The thinking budget is independent of `max_tokens`."* With extended thinking on Claude Opus 4.6 and earlier, `budget_tokens` has to be lower than `max_tokens`. A budget of 10000 is rejected alongside `max_tokens=1000` and succeeds alongside `max_tokens=16000`.